# Hostinger's Path to Horizons, Stage by Stage

This timeline follows Anthropic's Claude Platform case study of Hostinger, which gives no calendar dates for these stages.

**Stage 1: Growth.** Hostinger, a Europe-based company, grew from a bootstrapped startup into a web services platform with more than 3.5 million users in 150+ countries. Reliable, high-performance web solutions, 24/7 user support and exceptional affordability attracted a range of customers, from first-time bloggers to professional design firms.

**Stage 2: Churn.** Less-technical users were leaving early. Dainius Kavoliunas, Head of Product for Hostinger Horizons, attributed substantial early-stage churn to frustration with the steep learning curve of traditional web builders. An easier version of the existing platform would not have been enough, since these users wanted to describe a vision in natural language and have it come to life instantly.

**Stage 3: Launch.** In partnership with Anthropic, Hostinger released Hostinger Horizons, an AI-powered website and web app builder, in a project Kavoliunas led. An entrepreneur or business owner describes a functional idea, such as a fitness tracker or a specialized business tool, and the system creates a working application fitted to that person's needs.

**Stage 4: Results.** The case study reports that web creation went from a days-long technical challenge to a conversation lasting minutes, that early-stage churn shrank, and that Hostinger's addressable market came to include creators who couldn't navigate traditional builders.

**Stage 5: Further features.** As Claude's capabilities advance, the team explores additions such as Hostinger Reach, an AI marketing assistant that designs and writes polished, mobile-ready emails. Hostinger sees the partnership as central to its long-term mission of simplifying technology and empowering creators.